# How to Test a Zoom Team Chat Webhook by Hand

A Zoom Team Chat webhook is an HTTP POST request that Zoom sends to a chatbot's Bot Endpoint URL when an event such as a slash command or a button click occurs. The Zoom plugin for Claude, in the anthropics/knowledge-work-plugins repository, includes a webhook guide that describes a manual check of the endpoint and the signs of a working setup.

**Step 1: Use POST, not a browser.** Opening the endpoint in a browser produces "Cannot GET /webhook". The guide calls this normal: browsers issue GET requests, and the webhook accepts POST. Test with a POST request or through Zoom itself.

**Step 2: Send a POST with curl.** Set the base URL of the development server, then post a test event:

```bash
WEBHOOK_BASE_URL="http://YOUR_DEV_HOST:4000"

curl -X POST "$WEBHOOK_BASE_URL/webhook" \
  -H "Content-Type: application/json" \
  -d '{"event":"test"}'
```

**Step 3: Expect a rejection.** This request is supposed to fail signature verification, the check that confirms a webhook really came from Zoom. A reply of "Invalid webhook signature" is the correct outcome of the test.

**Step 4: Confirm with real Zoom traffic.** The guide names four success indicators:

1. Zoom validates the endpoint URL successfully.
2. Adding the bot fires `bot_installed`.
3. Using a slash command fires `bot_notification`.
4. Clicking a button triggers `interactive_message_actions`.